**I'm new to claude-for-manufacturing and a bit nervous. My understanding is that recording my choice of supplier doesn't notify anybody or touch our ERP. Have I got that right?**

You have. The plugin's supplier-bid contract states that a selection record, the record of which bid the buyer chose, "is not a purchase order and not an award notice." Writing it puts nothing into the ERP and sends nothing to the supplier. If you want an award notice for the winning supplier or regret notes for the others, those are produced as drafts, the same as every other supplier email. The record itself is internal, so prices, other bidders' names and the ranking do not go to any supplier.